When requests sent through a Claude SDK need to be attributed to a particular profile, the application creates the profile and then attributes requests to it. Later it can update the profile or delete it. Because every cloud platform has its own rules here, those should be checked before building. On Claude Platform this capability is named User Profiles.